Nine regional transit apps, all built by one vendor under one Apple developer team, are about to get a Claude-powered route explainer that calls the Claude API from the phone. The project lead wants to know who can register them and what to have ready.

The apps will use App Attest, which authenticates genuine iOS and macOS installations without an API key. Setup requires the Apple Developer Team ID and the admin role in the Claude Console organization. The admin opens `platform.claude.com/keys/app-integrations`, clicks **Create app integration**, and supplies:

- a name
- the workspace to bill, from the **Workspace** dropdown menu (it can't be changed later, and it can't have Anthropic Human Review turned off)
- the Apple Developer Team ID
- one or more bundle IDs, up to 32

Nine bundle IDs fit in one integration. The apps use it through the beta Claude for Foundation Models Swift package (OS 27 betas).